An organization that needs a Claude Code setting to hold regardless of what individual users configure can deliver it through Jamf, Iru (Kandji), Intune, or Group Policy. A setting delivered that way ranks highest in the precedence order, and a user has no way to override it, as the MDM (mobile device management) deployment examples README in the anthropics/claude-code GitHub repository explains. Claude Code calls these managed settings.